**ClaudeBot**

ClaudeBot is one of Anthropic's three web robots. It collects web content that could potentially contribute to training Anthropic's generative AI models, with the aim of enhancing their utility and safety. When a site restricts ClaudeBot's access, Anthropic reads this as a signal that the site's future materials should be excluded from its AI model training datasets. The signal is stated in terms of future materials.